Joy leads a video team that works with Claude in Slack. She used to compress long recordings before sharing them, because Claude asked for smaller versions. She also saw Claude follow an old style note in a long thread after the team had removed it.

Her team uses Claude Tag, and Claude Code 2.1.359, released on January 5, 2027, improved both points. In Slack, Claude can usually download much bigger files, such as long videos, instead of asking for a smaller version. In ongoing threads, when a channel's memory changes, Claude is often told to reread it, so it is less likely to follow outdated or removed notes.

Joy can try sharing the full recording first. Neither change is absolute: large downloads usually work, and the reminder to reread the channel's memory comes often, sometimes after a delay.